**Accuracy still too low after prompt optimization**

Suppose evaluations of a Claude application on Amazon Bedrock show that a complex task misses its accuracy target, and the prompt has already been optimized. That is the point at which extended thinking, the feature that lets Claude reason through a problem before responding, becomes worth considering. Reaching for it earlier skips two steps that should come first: measuring performance with evaluations and improving the prompt. Defining the needed accuracy level beforehand makes the choice a measured one, since thinking adds both token cost and latency.